**Q: If I turn on `clear_tool_results_above_tokens` in anthropics/commerce-agents, my stored conversation history stays intact, right? I don't want it rewritten.**

Right. The field turns on the API's server-side context editing, which works on the server's own copy of the conversation. Once a request passes the number of input tokens set in the field, the server clears the oldest tool results from that copy before the model reads it. It keeps the most recent three, which is the API's default. The stored history, its signed thinking blocks and the gates' session state are all left untouched. You can see when clearing happens, because a call on which the server cleared something logs one more line with the counts. This setting is the long-session mechanism for the 5.5 models on the Messages API runtimes.